**How to deploy `remoteFileDownloads` to Claude Desktop through device management**

The `remoteFileDownloads` key sets which files Claude Desktop users can download from an SSH host or a Code session in WSL, with the values `limited`, `all` and `none`. Before you start, know that delivering a profile or policy has a wider effect than this one setting. Even a profile or policy that contains nothing except `remoteFileDownloads` changes how WSL sessions and shell commands in Code sessions work on the device.

1. **Update every device first.** Bring all devices to Claude Desktop 5.1231.0 or later. On older Windows and Linux versions, a profile or policy that includes this key can switch off other settings, among them your inference provider or bootstrap keys.

2. **On Windows, consolidate before using machine policy.** If the key is going into machine policy (`HKLM`), move the full contents of the per-user policy (`HKCU`) into the machine policy. As long as `HKLM` holds `remoteFileDownloads`, Claude Desktop applies nothing from `HKCU`, so any setting left behind there stops working.

3. **Set the key in the right place.** Where a profile or policy already carries your inference provider or bootstrap keys, add `remoteFileDownloads` to that same profile or policy instead of creating a separate one.

On Linux, for example, the entry sits in `/etc/claude-desktop/managed-settings.json` alongside your other settings:

```json
{
  "remoteFileDownloads": "limited"
}
```

If that profile also holds inference provider or bootstrap keys, give the bootstrap response or the Enterprise Admin Console the same value, because either one overrides the profile when it leaves the key out.